Your organization holds Anthropic's approval, its policy doesn't require review, and the workspace still won't save with your own Amazon S3 bucket. In that situation, reload the Claude Console page and try the save once more, then contact your Anthropic account team if the same message returns. The failed attempt altered nothing. This advice covers two Enterprise Frontier Safeguards (beta) messages: the one stating that the feature needs Anthropic Human Review off, and the one stating that Anthropic doesn't offer Human Review of data in your own storage.